Holdings data is the starting material when an asset management team wants performance decks, portfolio reviews, portfolio attribution, or memos for its investment committee (IC memos). Claude brings the positions and attribution together into these documents, and shaping the investment thesis remains the team's job. This portfolio reporting work is what Anthropic lists for asset managers under Claude for Financial Services.